**Worked example: reading a Claude Tag API channel object**

Claude Tag is Claude serving as a teammate in Slack, and the Claude Tag API (beta, Claude Enterprise only) configures it. This Python SDK call sets up a channel, using Slack's workspace ID and the channel ID shown in the channel's details in Slack:

```python
import anthropic

client = anthropic.Anthropic()

channel = client.beta.organization.claude_tag.slack_channels.create(
    slack={"workspace_id": "T01ABCD2EFG", "channel_id": "C05HJKL6MNP"},
    settings={"instructions": "Answer in the language of the question."},
)
print(channel.id)
```

The result has the type `slack_channel`, and the script prints an ID like `slch_011CZkZmRt4vNq8sHbYw2KdX`. That `slch_` value is the one to send when you change the channel's settings. The Slack ID that you passed in does not serve for that.

Next comes `settings`, with six fields: `enabled`, `instructions`, `model`, `environment_id`, `guest_policy`, and `reply_mode`. For this new channel, `instructions` holds the sentence that was sent and the other five are `null`. The object reports stored values only, leaving out anything inherited. Because `enabled` is `null`, the channel inherits its on or off state, and you learn that state by reading what applies in the channel.

The `sources` object repeats the same six field names and identifies the level that each stored value comes from:

```json
"sources": {
  "enabled": null,
  "instructions": [
    {
      "type": "slack_channel",
      "slack_channel_id": "slch_011CZkZmRt4vNq8sHbYw2KdX"
    }
  ],
  "model": null,
  "environment_id": null,
  "guest_policy": null,
  "reply_mode": null
}
```

Here `instructions` is a list whose single entry points at the channel itself. Workspace objects carry `settings` and `sources` with the same fields, and a workspace's stored instructions are listed with the type `slack_workspace`.